A night-shift lead keeps arguing with day shift about which day a run of parts belongs to. After setup, she wants written confirmation of how the plant's clocks and shift cutoffs were recorded, and whether the clocks were checked against each other.

The time configuration report from the `onboarding` skill of the Claude for Manufacturing plugin holds three things. It gives the declared time zone for each data source. It gives the shift and day boundary rules. It also gives the result of the offset self-check, the Step 4 cross-check of a shared event for clock skew between systems.

That result is reported even when it is zero. A report showing no skew therefore still states the outcome of the check, and she can read it next to the boundary rules that settle her question.